**Moving the Auto mode beta value from header to body for Bedrock**

Claude Desktop sessions that ask the model provider to review Auto mode actions send a beta value in the `anthropic-beta` request header: `dangerous-tool-use-2026-09-03`, or `dangerous-tool-use-2026-10-15` in newer versions of Claude Code. Forwarding that header as is isn't enough when your LLM gateway calls Amazon Bedrock in the InvokeModel format, since Bedrock looks for beta values in the body instead. For every request whose header holds either value, configure the gateway to write the value into the body field named `anthropic_beta`.